When AWS credentials already sit where the AWS Node SDK looks for them, TypeScript or JavaScript code does not have to pass any keys in order to reach the Claude API via AWS Bedrock. The usual places are the environment variables `AWS_ACCESS_KEY_ID` and `AWS_SECRET_ACCESS_KEY` or a shared file at `~/.aws/credentials`. This setup is exactly what the Anthropic SDK for AWS Bedrock assumes when its `AnthropicBedrock` client is built with an empty argument list:

```js
import { AnthropicBedrock } from '@anthropic-ai/bedrock-sdk';

const client = new AnthropicBedrock();
```